**Uploading a skill version with a gcloud access token**

In the curl request below, a `gcloud` access token fills the `Authorization` header, and the URL path holds the Google Cloud project, `locations/global`, the workspace ID and then `/invoke/v1/skills/$SKILL_ID/versions`. The skill's files are sent as multipart form data under `files[]`.

```bash
curl https://claude.googleapis.com/v1/projects/$ANTHROPIC_GOOGLE_CLOUD_PROJECT/locations/global/workspaces/$ANTHROPIC_GOOGLE_CLOUD_WORKSPACE_ID/invoke/v1/skills/$SKILL_ID/versions \
    -H 'Content-Type: multipart/form-data' \
    -H 'anthropic-version: 2026-10-21' \
    -H "Authorization: Bearer $(gcloud auth application-default print-access-token)" \
    -F 'files[]=@/path/to/file'
```

That request is the Google Cloud (Anthropic managed) form of Create Skill Version.